A music-theory practice app prototyped on the Claude API eases Claude's effort once a harmony exercise is solved. The company is now choosing a cloud provider and wants to keep that behavior.

The behavior is per-message effort: an empty `system` message with `output_config.effort`, enabled by the beta value `mid-conversation-output-config-2026-07-01`. Beyond the Claude API, it is in beta on Amazon Bedrock, Amazon Bedrock (`bedrock-runtime`), Claude Platform on AWS, Microsoft Foundry, and Claude Models on Google Cloud in both the Anthropic managed and Google managed versions.

Each platform covers select models. Amazon Bedrock supports Claude Fable 5.1, Claude Mythos 5.1 and Claude Opus 5.5. Microsoft Foundry (hosted on Azure) supports Claude Opus 5.5, Claude Opus 5, Claude Sonnet 5.6, Claude Sonnet 5.5 and Claude Haiku 5.5. On `bedrock-runtime`, the beta value goes in the request body's `anthropic_beta` array.